**Ending a background task and seeing the confirmation**

When a background task in a Python Agent SDK session is no longer wanted, you can halt it by its ID. The outcome is reported in the message stream, not as a return value: a `TaskNotificationMessage` with status `"stopped"` arrives afterward. The method that triggers this is `stop_task()` on `ClaudeSDKClient`.

```python
from claude_agent_sdk import ClaudeSDKClient


async def cancel_background_task(client: ClaudeSDKClient, task_id: str) -> None:
    await client.stop_task(task_id)
```